# Predict the outcome: four Claude Tag applies

Each case uses the Anthropic Terraform provider with Claude Tag, whose API is in beta for Claude Enterprise organizations. "The five settings" means `enabled`, `instructions`, `model`, `environment_id` and `guest_policy`.

**Case 1.** A channel has all five settings stored. Its `anthropic_beta_claude_tag_slack_channel` resource is changed to `settings = {}` and applied.

*Outcome:* all five are cleared at once and the channel inherits each of them. The old values are unrecoverable. The workspace resource, `anthropic_beta_claude_tag_slack_workspace`, reacts the same way. The exception is a stored restricted runner pool ID in `environment_id`, which makes the apply fail with `runner_pool_restricted`.

**Case 2.** A channel stores `enabled` as `true`, the inherited value is `false`, and someone deletes the `enabled` line as clutter.

*Outcome:* the stored `true` disappears, the inherited `false` takes over, and Claude goes off in that channel.

**Case 3.** A new workspace resource omits `instructions` and adds:

```hcl
lifecycle {
  ignore_changes = [settings.instructions]
}
```

The workspace was not imported.

*Outcome:* the stored instructions are cleared. A workspace resource's first apply always clears omitted settings, and `ignore_changes` plays no part in it.

**Case 4.** An engineer writes a channel resource for a channel that is already set up and reads the plan, expecting to see what would be lost.

*Outcome:* the plan warns that settings will be cleared without showing their stored values, and the first apply clears whatever is omitted. Importing the channel first is the way to see those values and keep them.